**`GetPromptResult` fields (MCP 2026-07-28)**

`GetPromptResult` is the result that a server returns for a `prompts/get` request in Model Context Protocol (MCP) version 2026-07-28. It requires `resultType`, a string that tells the client how to parse the result, and `messages`, an array of `PromptMessage` objects. A `description` of the prompt and a `_meta` object of type `ResultMetaObject` are optional. The index signature permits additional keys beyond these four.

```ts
interface GetPromptResult {
  _meta?: ResultMetaObject;
  resultType: string;
  description?: string;
  messages: PromptMessage[];
  [key: string]: unknown;
}
```